Everything looks healthy on the dashboard of a meeting-notes product: a consulting client's requests succeed without errors. Yet the client, which holds its own bucket, reports that nothing new has shown up for days. The developer finds that a background job still sends the client's requests through the company's general workspace.

Under Enterprise Frontier Safeguards (EFS) on Claude Platform, a workspace that isn't linked to a customer still accepts that customer's requests. It handles the data with its own key, its own bucket, and its own retention settings. A successful response therefore doesn't prove that the client's storage was used.

The developer moves the job to the workspace linked to the client and includes the client's user profile ID on every request. The client then checks its bucket, allowing time for new objects to appear.